The Claude Security Plugin's GitHub Action takes four inputs for workload identity federation, each read from a repository variable that holds an ID copied from the Claude Console. The workflow also adds `id-token: write` to `permissions`. Do not pass `anthropic_api_key` as well, because a key takes precedence over federation.

```yaml
      - id: claude-security
        uses: anthropics/claude-plugins-official/plugins/claude-security
        with:
          anthropic_organization_id: ${{ vars.ANTHROPIC_ORGANIZATION_ID }}
          anthropic_federation_rule_id: ${{ vars.ANTHROPIC_FEDERATION_RULE_ID }}
          anthropic_service_account_id: ${{ vars.ANTHROPIC_SERVICE_ACCOUNT_ID }}
          anthropic_workspace_id: ${{ vars.ANTHROPIC_WORKSPACE_ID }}
```